Once an international expansion project is underway, its status shifts as work gets done, with some items becoming unblocked and others falling overdue. The Employment Legal plugin in the Claude marketplace has a skill for refreshing that picture by working out what can now proceed, marking overdue items and bringing forward the next priorities. That skill, meant for in-progress projects, is `expansion-update`.